**I'm new to this. What does the Claude Team plan actually let coworkers do together?**

The Claude Team plan gives teammates a shared workspace. Anthropic, describing the plan in its January 28, 2026 update, named two things that people do there. First, everyone can collaborate with Claude on projects. Second, teammates can access internal knowledge through connectors, the feature by which that knowledge is reached from the workspace. Both capabilities are described as open to everyone in the workspace. Alongside the shared workspace, the plan has centralized admin controls and billing for managing the team.